Understanding architecture and tracking dependencies across several repositories is what Anthropic's case study means when it describes agents with deep multi-repository awareness. The company that created those agents, with help from the Claude Agent SDK, is Zencoder, a provider of AI agents for software engineering. As a measure of scale, the case study cites a million-plus lines of code that Zencoder processed with Claude across multiple repositories at the same time.